# Review notes: rollout plan for end-customer ZDR on Claude Platform

The plan under review comes from a company whose product lets users write their own prompts to Claude. It wants to offer zero data retention (ZDR) to its customers ("end customers") and has two organizations that aren't linked in Anthropic's Verification Portal.

> 1. Email all customers that ZDR is now active.
> 2. Link both organizations, and unlink them later if needed.
> 3. Accept the terms.
> 4. Keep all customer traffic in one workspace.

**Missing first check.** Only some companies can offer ZDR to end customers, and only on certain models, so confirm that this company can. Because its users prompt the model, this is a promptable offering, where accepting the terms and checking end-customer eligibility are both required. A product whose users can't direct or prompt the model would first check whether it needs the terms.

**Item 1.** Move it to the end and narrow it. An end customer should hear that ZDR applies only when four things are true: access is on, eligibility is recorded, the customer is marked, and the traffic has moved.

**Item 2.** The fallback doesn't exist, because the company can't undo a link on its own. Decide now between accepting the terms in each separate organization and linking at portal.anthropic.com/linked-accounts to accept once.

**Item 4.** For the models that the terms cover, requests belong in two groups, for example one workspace each. Eligible end customers get ZDR, and the others stay on standard data retention.

**Revised order.** Get the terms, have an admin accept them, check eligibility and move traffic, and then notify the eligible end customers.